# Code Review: Paging Through Claude Tag Bundle Credentials in Bash

A colleague submitted this script for the Claude API's beta Claude Tag endpoint List Bundle Credentials, which returns the credentials held by a Bundle:

```bash
curl -s "https://api.anthropic.com/v1/organizations/claude_tag/bundles/$BUNDLE_ID/credentials?limit=500&page=2" \
    -H "Authorization: Bearer $ANTHROPIC_API_KEY" | jq '.[]'
```

**`limit=500` is out of range.** The parameter takes a number between 1 and 100, and leaving it out gives 20 items per page.

**`page=2` treats the cursor as a page number.** The `page` parameter expects the opaque cursor taken from `next_page` in an earlier response. `next_page` turns null on the final page, which is the signal to end the loop.

**`.[]` assumes the wrong shape.** The body is an object with `data`, an array of `BetaClaudeTagBundleCredential` objects ordered newest first, and `next_page`, a string or null.

**Errors go unnoticed.** Besides the general HTTP errors, the endpoint can answer 403 with `api_key_scope_missing`, `claude_tag_writes_not_enabled`, `compliance_configuration_restricted` or `organization_level_scoped_api_key_required`. The code sits in `error.details.error_code`.

Revised version:

```bash
URL="https://api.anthropic.com/v1/organizations/claude_tag/bundles/$BUNDLE_ID/credentials"
cursor=""
while true; do
  args=(--data-urlencode "limit=100")
  [ -n "$cursor" ] && args+=(--data-urlencode "page=$cursor")
  body=$(curl -s -G "$URL" "${args[@]}" \
    -H 'anthropic-version: 2026-10-21' \
    -H 'anthropic-beta: experimental-claude-tag-2026-10-21' \
    -H "Authorization: Bearer $ANTHROPIC_API_KEY")
  if echo "$body" | jq -e '.error' > /dev/null; then
    echo "$body" | jq -r '.error.details.error_code // .error' >&2
    exit 1
  fi
  echo "$body" | jq -c '.data[]'
  cursor=$(echo "$body" | jq -r '.next_page // empty')
  [ -z "$cursor" ] && break
done
```